Renée manages the books for a small event-rental company and notices that the list of bills proposed for payment is shorter than her inbox. She needs to know whether something got lost.

The ap-processor skill in Anthropic's Small Business plugin has Claude exclude four kinds of bills from a proposed payment run automatically:

- bills with unresolved exceptions
- bills with a low-confidence total
- anything already paid by card through Ramp or Expensify
- bills in active dispute

The skill also instructs Claude to say what was excluded and why. Its stated reason is that "A silently dropped bill becomes a late bill." Renée should therefore find each missing bill named alongside the proposal with its cause. The skill's made-up worked example does this by listing three held bills, two with quantity variances and one with an unreadable total.